# Three places where Claude Enterprise access is controlled

Access in a Claude Enterprise (claude.ai) organization is set in three places: the Admin API, the organization settings in claude.ai, and the company's identity provider. Knowing which place owns an object tells an administrator where a change has to be made.

**The Admin API.** User management is part of the Admin API rather than a product of its own. Its member and invite endpoints under `/v1/organizations/` are shared with Claude Console organizations, while its group and custom-role endpoints exist only for Claude Enterprise. When creating an invite or updating a role, the API can assign `user` or `managed` and nothing else. Given the `write:rbac_groups` scope, it can create a group, rename it, delete it, and change who belongs to it.

**claude.ai organization settings.** Two kinds of role live here. Administrative roles, such as owner and membership admin, are assigned in settings, and their holders are out of the API's reach for both modification and removal. Custom roles are also managed in settings. The API can list them and show their permissions, but it offers no way to edit them.

**The identity provider.** A group that the identity provider provisioned carries `source_type: "scim"`. Its name and member list belong to the provider, so `write:rbac_groups` does not make it editable through the API.

Some operations are unaffected by the organization's single sign-on mode. Reads always work, which means a reporting tool can list members, groups, and custom roles under any configuration. Signing a member out everywhere, which is in beta, also works in every mode.

For example, an administrator who wants to promote a colleague to membership admin opens claude.ai settings, one who wants to rename a SCIM group opens the identity provider, and one who wants a new group can call the API.